To get a short summary of a Claude Code session right away, without waiting for the automatic recap that appears after you step away, request one yourself at the prompt. Who sends the request matters: when it comes from a prompt sent by a cloud scheduled task, or through a relayed message from a Slack, Teams, or project thread, the result is a notice and no summary. The command for on-demand summaries is `/recap`.